**Which install do I remove to free a CA slot on a Claude Enterprise MCP tunnel?**

*We have two clusters on one MCP tunnel, each with its own CA, so we're at the limit of two. I understand one install has to go before a replacement. Which one, and when can it come back?*

Remove the install whose certificate authority (CA) has expired or will expire first. If you added hosts to that install, remove those hosts before the install itself.

When it returns depends on the remaining CA. If that CA needs no replacement, add the install again, and you're finished. If it does, wait until the replacement procedure's last step is complete, because re-adding the install brings a new CA that takes the slot the procedure needs. In either case, don't reuse a revoked CA.